Which part of a veterinary-clinic intake bot is eating the budget? Its developer has been guessing, shortening one prompt this week and dropping a tool the next, without knowing which change matters on the Claude API bill. The Claude API skill for Claude Code has a command for this stage, `cost-optimize`. It builds a profile of where the workload's tokens are spent and then works through the cost levers in their recommended order, starting with prompt caching, which reuses repeated context instead of paying full input price for it each time. The developer types this in Claude Code:

```text
/claude-api cost-optimize
```

Order matters: this command is meant to run before any search for further savings. Once it has finished, the skill's separate `hillclimb` command can take over that search, run from the directory holding the bot's evaluation.